**`invalid_request_error` (400) in the Claude API**

`invalid_request_error` is the error type that the Claude API pairs with HTTP 400. It signals an issue with the format or the content of the request. The type isn't exclusive to status 400: the API might also attach it to other 4XX status codes that have no dedicated error type. The 4XX codes with their own types are 401, 402, 403, 404, 409, 413 and 429.